# Design note: what is reversible in a Claude Desktop on 3P import

In Claude Desktop on third-party (3P), bringing local history in and taking an import out carry different risks.

**Importing leaves the originals alone.** The **Import from Claude** wizard copies local sessions and does not move them. After an import, the history from the earlier install is still where it was.

**Removing is permanent.** Each import is listed under **Import history** in **Settings > Import & export**, with a **Remove** button beside it. Clicking **Remove** undoes the import, and that action itself can't be undone. It deletes the sessions that the import brought, together with anything you added to those sessions afterward. It can also delete the projects that the import created, as well as the designs and slide decks that came with it.

The consequence is that new work inside an imported session is exposed. If you continued an imported session in Claude Desktop, removing the import deletes the continuation along with the session.

**Projects depend on the app version.** In Claude Desktop 20.24353.0 or later, two rules apply:

* A project in which you started a chat, a task, or a Code session is kept.
* When a project is deleted, its memory notes are deleted with it.

On an earlier version, delete a project's notes before removing the import if you want them gone, because the app no longer shows them afterward. Imported memory outside projects stays until you delete those notes yourself.